**Getting a 401 during MCP tunnel setup in Claude Enterprise. I pasted the token this morning, so it can't be bad, right?**

The token may be fine, so start with the network path. A forward proxy that strips the `anthropic-beta` header causes this 401. If yours does that, configure it to pass the header through, then run setup again.

If no proxy removes the header, the credential is the problem, in one of two ways. The setup token may no longer be valid. Or the value you pasted may be a different credential, such as a connect token or a Developer API key, neither of which works for setup. Both cases have the same fix, which is to run setup with a new token.